"Zero risk isn't the job: a CISO's guide to agentic AI," by Anthropic Deputy CISO Jason Clinton, advises keeping agent connectors on the corporate side of the corporate/production data boundary. If connectors access information from untrusted sources, human review should be required for any destructive or one-way decision. Data that must cross the boundary should go through DLP (data loss prevention) or DSPM (data security posture management) controls. For a personal email agent that uses web search results as input, the guide recommends a default of creating drafts only, never automatically sending them externally without human review.